An integration developer at a travel agency has an agent call a supplier's booking service. The request works from her laptop, yet inside the agent's sandbox the secure connection fails, while other HTTPS services respond normally.

If she runs Claude Managed Agents self-hosted sandboxes on Kubernetes, she should inspect the supplier's certificate chain. Both images of that recipe omit four roots from their trust store: emSign ECC Root CA - G3, emSign Root CA - C1, emSign ECC Root CA - C3 and AAA Certificate Services. A program in those images cannot connect over TLS when two conditions hold together: the program reads the image's trust store, and the service's certificate chain ends only at one of those four roots. If the supplier's chain terminates solely at AAA Certificate Services, for example, this known gap explains her failure.